**Captions & Transcription Guide (zoom-meeting-sdk-windows)**

The Captions & Transcription Guide, `examples/captions-transcription.md`, is the zoom-meeting-sdk-windows skill's document on live transcription in the Zoom Windows Meeting SDK. It covers automatic speech-to-text, multi-language translation and manual closed captions, the last of which the skill marks as a host feature. The skill is one part of the partner-built Zoom plugin in Anthropic's knowledge-work-plugins repository.